`claude_code.host.mobile_simulator.action` is an OpenTelemetry event that Claude Code exports, with its `event.name` attribute set to `"host.mobile_simulator.action"`. Each one records an action handled by the iOS Simulator tools built into Claude Desktop, for example a tap that Claude asked for. The event needs Claude Code v2.1.213 or later. It is not a complete log of simulator tool calls, because some calls never produce it, including calls that Claude Code rejects.